Every time his MCP tool runs, a bakery owner's nephew wants it to deliver the shop's short allergen sheet in full, inside the result itself, with no second fetch. He is unsure how to package a whole file that way.

The answer is the embedded `resource` content type, described in the tool-design reference of the `build-mcp-server` skill from the `mcp-server-dev` plugin in anthropics/claude-plugins-official. It inlines the full content in the tool result and has this shape:

```
{ type: "resource", resource: { uri, text|blob, mimeType } }
```

The outer `type` is `"resource"`. The nested `resource` object holds a `uri`, the content as either `text` or `blob`, and a `mimeType`. This differs from `resource_link`, which only points to content that the client fetches later. The reference says to embed when content is small and always needed, which describes his sheet.